`ANTHROPIC_BASE_URL` holds a server address, and its companion `ANTHROPIC_API_KEY` holds an API key. Both are read by the SDK and by the `ant` CLI. For a self-hosted Claude Managed Agents server, set the first to your server's address and the second to the server API key, in a terminal reserved for that server. Any `ant` command typed there then goes to your server:

```bash
ant beta:agents list
```

Claude Code and `docker compose` read these same variables, so don't run either of them in that terminal.